A board member with no statistics training is sent the modeling part of a trial forecast the night before a funding vote. He asks how far he must read before the text turns technical. In the Clinical Trial Forecast skill, from the anthropics/life-sciences repository, that part is the file `sim_report.md`, the simulation chapter of the report. The skill's simulation brief, which instructs the agent that builds the model, fixes the chapter's order as "plain language first, numbers second, code last". He can begin at the top, where the brief places the plain-language account. The numbers follow it, and the code sits at the end of the chapter for colleagues who want to inspect it.